**What `revoked_connection_ids` can and can't tell an app**

`revoked_connection_ids` is the array in the HTTP 200 body from the Claude Platform OAuth (beta) revocation endpoint, and it holds the IDs of the connections that the request ended.

```json
{"revoked_connection_ids": ["ocon_01HV9Z"]}
```

It can be empty, without any stated reason. The possible causes are a token or ID that is unknown or belongs to another app, a connection that had ended earlier, and a request that ended a token but no connection.